Late on a Friday, a podcast producer named Lucía asks Claude Code for her recent Zoom recordings and gets this back instead:

```
-32001 Access token is required
```

She is using the partner-built Zoom plugin from Anthropic's knowledge-work-plugins repository, and its zoom-mcp runbook lists this error among its quick fixes. The likely cause is that the token environment variable is missing or empty. The Zoom MCP server, the plugin's connector to Zoom, needs a bearer token supplied that way.

The fix has two steps. Lucía first exports `ZOOM_MCP_ACCESS_TOKEN`, in the form the plugin's README shows:

```bash
export ZOOM_MCP_ACCESS_TOKEN="your_zoom_user_oauth_access_token"
```

Then she restarts Claude Code. The runbook's check `echo "${ZOOM_MCP_ACCESS_TOKEN:+set}"` tells her whether the export took hold, because empty output means the token still needs exporting.